**Subagents and the `tools` field on `AgentDefinition`**

Subagents help long-running Claude Agent SDK agents keep their context small. A subagent handles a subtask and returns only its final response, so the main agent's context grows by a summary instead of by the subtask's whole transcript. The `tools` field on `AgentDefinition` controls which tools a subagent gets. Since every tool definition takes up context space, set `tools` to the minimum set the subagent needs for its job.